An evaluation harness runs test cases against an agent and scores the results. In the week-one request list of Anthropic's article "Don't let infrastructure slow down your agent build," the thing to ask for is a person: a named engineer with time to build the runner and the first graders. The team building the agent usually owns this item, and a lack of dedicated engineering bandwidth is what can slow it down.